**An error tab instead of the session viewer**

Your browser displays an error where a Claude Managed Agents session should be. Within 2 minutes of the URL being printed, pasting it by hand into a browser on the same machine is the first remedy. Next comes a fresh URL: press Ctrl+C, repeat `ant beta:sessions connect` with `--web --no-browser`, and paste that one. The last fallback is the terminal view, reached by pressing Ctrl+C and dropping `--web`. A machine without a browser starts at that fallback, because other machines cannot connect to the local server. The command needs `ant` CLI 1.32.0 or later.